Noor administers nightly data imports at a university through a Model Context Protocol (MCP) client. It subscribes to a status resource and waits. When nothing arrives for an hour, she wants a button that asks the server whether work is still moving.

A subscription cannot power that button. As MCP proposal SEP-1686 (Tasks, created 2025-10-20) pointed out, resource subscriptions are push-based, so the client waits for change notifications instead of polling. That suits some use cases, but it does not let a client proactively and deterministically check that work is progressing, which was the original intent of the tasks proposal.

With tasks on a supporting server, the client polls `tasks/get` for the status of a job identified by its task ID. SEP-1686 is a Final historical record of the experimental `2025-11-25` feature; the current specification carries the authoritative requirements.